"Putting it all together and next steps" is the closing section of the Claude Academy course "AI Capabilities and Limitations". It contains the lessons "When Properties Collide" and "Next Steps", in that order. The section follows Steerability, the last of the course's four core topics, and "Next Steps" is the lesson directly before the Course Quiz.